A developer who wants Haiku for requests billed to a customer's linked organization has two options, `claude-haiku-4-5-20251001` and `claude-haiku-5-5`. Fable offers three: `claude-fable-5`, `claude-fable-5-1` and `claude-fable-5-2`. Mythos offers four: `claude-mythos-preview`, `claude-mythos-5`, `claude-mythos-5-1` and `claude-mythos-5-2`. All of them are on the supported model list for Linked billing, a Claude Platform OAuth feature in beta on the Claude API.